**Export and import between computers** is a switch in the Claude for Government admin portal, under **Settings > Config > Product availability**. A tenant administrator or organization owner turns it on to let members move their Claude Desktop data to another computer with a zip file. A tenant is the agency's Claude for Government deployment. The switch is used in place of the `claudeAiImport` keys that other deployments set.